**We do some check-ins by phone between clinic appointments. I figured those can stay out of the Schedule of Activities since nobody comes on site. Is that how the NIH/FDA protocol template treats them?**

Those calls belong in it. The NIH/FDA clinical trial protocol template bundled with the `clinical-trial-protocol` skill in Anthropic's healthcare GitHub repository says the Schedule of Activities (SoA, Section 1.3) must capture the procedures accomplished at each study visit and all contact with study participants, and it gives telephone contacts as its example. The schedule also has to include any tests used for eligibility, for participant randomization or stratification, or for decisions on discontinuing the study intervention, meaning the drug, biologic or device under study.